**Q: I see there's an effort setting. When would I turn it up or down for Claude Fable 5 in Claude Cowork?**

Claude's effort setting lets you further tune your model choice. Anthropic says that at higher effort, Claude Fable 5 plans more before it starts a job and checks in more throughout its run. It advises keeping effort higher for complex or multi-step projects you expect Claude to complete from beginning to end. Lower effort gives a faster response while still drawing on Claude Fable 5's intelligence. Anthropic suggests considering it for tasks that need frontier judgment but not deep exploration, such as agentic runs made of many easy steps, or work where the result is easy for Claude to check.